The interactive scenario explorer is one of the outputs that Claude Opus 5.5 builds when it stress-tests a financial plan. It lets the user toggle individual strategies on and off and watch the probability distribution of outcomes shift in response. The user can also adjust the assumptions for returns, inflation and spending.